A Java backend for a vending-machine restocking assistant calls several Claude models. When old history gets altered, some calls fail and others go through, and the developer wants a single code path.

On models with preserved thinking, such as Claude Sonnet 5.5 and Claude Sonnet 5.6, the Claude API checks that `system`, `tools`, and earlier messages haven't changed since each thinking block was produced. The default result of failing this prefix check varies by model. Setting `prefix_mismatch_behavior` to `"error"` on every request turns each failure into a 400 error to catch in code. In the request body:

```json
"thinking": {
  "type": "adaptive",
  "block_binding": {"prefix_mismatch_behavior": "error"}
}
```

The Java and PHP SDKs spell it `prefixMismatchBehavior`, while C# and Go use `PrefixMismatchBehavior`. It requires the beta header `thinking-binding-controls-2026-08-01`, acts only on the request that carries it, and causes a 400 error if sent with thinking off.